**Secrets and organization-level operations in CloudTrail (Claude Platform on AWS)**

Vault credentials and webhook signing secrets are the reason CloudTrail does not treat vault and webhook actions on Claude Platform on AWS as Data events: actions holding such secrets gain from audit logging that is on by default. A second set shares their class for being organization-scoped control-plane operations, covering workspaces, external keys, telemetry destinations, compliance, and rate limit increase requests. CloudTrail classifies both sets as Management events.